**Q: I expected listing an MCP directory resource to give me the whole tree. Does it recurse? And how do I spot the folders?**

It doesn't return the whole tree. In the TypeScript Agent SDK, the `ReadMcpResourceDirTool` tool returns only the direct children of an MCP (Model Context Protocol) directory resource. Its output type is `ReadMcpResourceDirOutput`, and the children arrive in a `resources` array where each item has a `uri`, a `name` and an optional `mimeType`. Subdirectories are the entries whose `mimeType` is `"inode/directory"`:

```typescript
function subdirectories(output: ReadMcpResourceDirOutput) {
  return output.resources.filter(
    (r) => r.mimeType === "inode/directory"
  );
}
```

If the MCP server couldn't list the directory, the optional `error` field holds a human-readable message, so check it when handling the result.